A technical writer's bot posts release notes into Zoom Team Chat, and he wants a bold heading, one ordinary sentence, and a line where a command name appears in code formatting.

Each need maps to one of the three text components described in the message card reference of the partner-built Zoom plugin, in Anthropic's knowledge-work-plugins repository. The `message` component holds plain text. The `header` component holds title text and accepts an optional `style` object, such as `{ "bold": true, "italic": false }`. The `styled_text` component takes markdown-like styling for bold, italic and code. He places all three in the card's `body` array:

```javascript
[
  { "type": "header", "text": "Main Heading",
    "style": { "bold": true, "italic": false } },
  { "type": "message", "text": "Hello, this is plain text" },
  { "type": "styled_text", "text": "**Bold** *italic* `code`" }
]
```